**Welcome note to a teammate inheriting our PDF feature**

Hi Dana,

Before you open the repository, here is how our C# service sends PDFs to Claude. Some of what you'll find in old commits is out of date.

The Claude Files API is out of beta. Our code calls `client.Files` and sends no beta header, which works on Anthropic C# SDK 12.41.0 or later, so please don't let the package fall below that version. If `files-api-2025-04-14` shows up in a branch, that code predates the change and should be moved off the header.

The header also affects what comes back. A request that sends it receives a file's expiry (`ExpiresAt` in C#) only when an expiry is set. For anything involving expiry, use `client.Files` without the header.

The feature itself is a pair of calls. `client.Files.Upload` takes a `FileUploadParams` and returns a `FileMetadata`, which we name `meta`. Then `client.Messages.Create` refers to the PDF through `meta.ID`:

```csharp
var message = await client.Messages.Create(new MessageCreateParams
{
    Model = "claude-opus-5-6",
    MaxTokens = 1024,
    Messages =
    [
        new UserMessageParam
        {
            Content = new List<ContentBlockParam>
            {
                new DocumentBlockParam { Source = new FileDocumentSource { FileID = meta.ID } },
                new TextBlockParam { Text = "Summarize this document." },
            },
        },
    ],
});
```

Read the content list from the inside out. `FileID` holds the upload's identifier, `FileDocumentSource` carries it, and `DocumentBlockParam` takes that as its `Source`. The document block comes first, and the `TextBlockParam` with the prompt follows it in the same `UserMessageParam`.